**Tool definitions as the source of selection problems**

Tool definitions, meaning the names, descriptions and schemas sent to the Claude API, are the usual place to look when tool selection goes wrong. Ambiguous descriptions are the likely cause of Claude calling one tool when another was intended. Sharpen each description so that it states when to use the tool, not only what the tool does. For a tool that receives no calls at all, a name collision is a likely cause, so scan the tool list for duplicate names.